**Q: I'm building against Zoom with Claude and want one place that explains fetching a meeting and then listening for its events. Does the Zoom plugin have anything on that?**

Yes. The Zoom plugin is a partner-built Claude plugin kept in the GitHub repository anthropics/knowledge-work-plugins, and its general skill includes a use-case guide titled "Retrieve Meeting Details and Subscribe to Events". The guide sets out the ways to retrieve Zoom meeting details and subscribe to events. It starts from the observation that "subscribe to events" has several meanings in Zoom, and that each meaning calls for a different combination of the plugin's skills. The file is at `partner-built/zoom-plugin/skills/general/use-cases/retrieve-meeting-and-subscribe-events.md`.